**Design note: organizing an internal runbook for Claude model upgrades**

*Context.* Our platform group maintains a runbook with one entry for each Claude model that product teams may upgrade to from an earlier Claude version. Every entry links to Anthropic's migration guide for that model. The first draft assumed five models and five links, and that assumption does not match how the Claude Platform documentation is arranged.

*Finding.* Five target models are covered by four migration guides. Three of the guides deal with a single model each: Claude Opus 5.6 has its own, Claude Sonnet 5.6 has its own, and so does Claude Haiku 5.5. The fourth is shared. Its title is "Claude Fable 5.2 and Claude Mythos 5.2 migration guide", and it documents the move to either of those two models.

*Decision.* The runbook keeps five entries, because engineers search by model name, but it uses four distinct links:

| Runbook entry | Guide it links to |
|---|---|
| Claude Fable 5.2 | Claude Fable 5.2 and Claude Mythos 5.2 migration guide |
| Claude Mythos 5.2 | Claude Fable 5.2 and Claude Mythos 5.2 migration guide |
| Claude Opus 5.6 | Claude Opus 5.6 migration guide |
| Claude Sonnet 5.6 | Claude Sonnet 5.6 migration guide |
| Claude Haiku 5.5 | Claude Haiku 5.5 migration guide |

The Claude Mythos 5.2 entry carries a short remark that the repeated link is intentional, so that nobody removes it as a copy-and-paste error.

*Performance data.* We considered writing our own comparison of the five models into the runbook and rejected the idea. Anthropic directs migrating developers to the Models overview for performance comparisons, so each entry links there. A team that is undecided between, for example, Claude Sonnet 5.6 and Claude Opus 5.6 reads that overview first and then opens the guide for the model it picks.